**A rejected thinking configuration in an Agent SDK application**

An application built on the Agent SDK can fail with a 400 that says `"thinking.type.enabled" is not supported for this model`. What needs upgrading there is the SDK package. For TypeScript, v0.3.284 is the floor for Sonnet 5.5, v0.3.280 for Opus 5.5, v0.3.219 for Opus 5, v0.3.197 for Sonnet 5, and v0.3.154 for Opus 4.8. For Python, Opus 4.8 calls for v0.2.88 or later of the Agent SDK.